Léa, a developer in Lyon, speaks French to Claude Code in her terminal, but it is listening for English. She looks for a separate speech option and can't find one.

Voice dictation in Claude Code uses the same `language` setting that controls Claude's response language. If that setting is empty, dictation defaults to English, which explains her result. She sets it in `/config` or in settings:

```json
{
  "language": "fr"
}
```

The setting governs Claude's responses as well as her dictation.

The Claude Code VS Code extension adds one step to the lookup. There, when `language` is empty, dictation uses VS Code's `accessibility.voice.speechLanguage` setting before defaulting to English. Both the CLI and the extension need a Claude.ai account, and the extension's dictation is unavailable in VS Code Remote sessions such as SSH, Dev Containers, and Codespaces.